**I annotated my ServiceAccount with a role ARN. Will EKS now inject a token for Anthropic too?**

```yaml
apiVersion: v1
kind: ServiceAccount
metadata:
  name: inference-worker
  namespace: inference
  annotations:
    eks.amazonaws.com/role-arn: arn:aws:iam::123456789012:role/inference-worker
```

No, the annotation produces only the AWS token. When the EKS pod identity webhook detects `eks.amazonaws.com/role-arn` on a ServiceAccount, it automatically projects a token with `aud: sts.amazonaws.com` and exposes the path as `AWS_WEB_IDENTITY_TOKEN_FILE`. That one is for assuming the AWS role.

Claude API Workload Identity Federation needs a token with the audience `https://api.anthropic.com`, and the webhook does not create it. You add it yourself in the Pod spec as a second projected `serviceAccountToken` with that audience, mounted at its own path.